**Two ways to supply search results: which one fits which app?**

*Architecting two products on the Claude API. One is a chat assistant whose follow-up questions are unpredictable. The other retrieves passages up front from a form submission.*

They map to different methods. For the chat assistant, use tool-based search results (Method 1): your custom tool returns `search_result` blocks in its tool result, which suits real-time searches and dynamic RAG (Retrieval-Augmented Generation). For the form-driven product, use top-level search results (Method 2): the content is already fetched, so place the blocks directly in the user message. The Messages API also lets one conversation use both. Managed Agents is more limited and accepts `search_result` blocks only in tool results, not in `user.message` events.